The build-connector skill in Anthropic's small-business plugin has a rule about vendor APIs: even when discovery turns up a clean documented API, "that is context, not a build path." Claude is not meant to hand-build an integration against it. The skill allows two build paths instead. Zapier is the first, and a scheduled export, meaning a report or CSV the tool delivers on a timetable, is the alternative when Zapier lacks the tool.